**Opus 4.8 → Opus 5.6. What stays put, what shifts?**

The size limits stay put: both models have a 1M-token context window and a 128K-token max output on the synchronous Messages API. Four things shift:

| | Claude Opus 4.8 | Claude Opus 5.6 |
| :--- | :--- | :--- |
| Price per million tokens (input / output) | $5 / $25 | $4 / $20 |
| Reliable knowledge cutoff | Jan 2026 | Oct 2026 |
| Thinking | Adaptive | Adaptive (always on) |
| Default effort on the Claude API | `high` | `medium` |

Watch the last row. Effort steers how much the model thinks under adaptive thinking, so requests that leave it unset drop from `high` to `medium` when you switch to Claude Opus 5.6.